**Building "try asking" hints from what a server really offers**

Shoppers at a comic-book store see suggestion buttons above the chat box. The buttons are typed by hand and drift out of step with what the store's remote catalog server can do.

The Claude API's MCP connector (beta) reports a remote Model Context Protocol (MCP) server's tools in the response. Under `mcp-client-2026-09-15` or `mcp-client-2026-11-21`, whenever the API asks a server for its tools, it returns a block shaped like this:

```json
{
  "type": "mcp_tool_listing",
  "mcp_server_name": "example-mcp",
  "tools": [
    {
      "name": "echo",
      "description": "Returns the text it receives.",
      "input_schema": {
        "type": "object",
        "properties": { "text": { "type": "string" } },
        "required": ["text"]
      }
    }
  ]
}
```

`mcp_server_name` identifies the server. Every entry in `tools` carries a `name`, a `description` and an `input_schema`; `echo` takes an object with one required string, `text`. The store can draft its buttons from the descriptions, locating the block by `type` and not by position.